**Which namespace gets the alias when beta and non-beta Claude types meet (C#)**

Two plain `using` lines for the Anthropic C# SDK's Messages namespaces trigger CS0104, so a file that needs types from both must qualify one set. The beta namespace stays a regular import, which lets an unqualified `MessageCreateParams` resolve to the class for `client.Beta.Messages.*`. The non-beta namespace is the one placed behind an alias, and its types are written with that qualifier, as in `NonBeta.MessageCreateParams`.

```csharp
using Anthropic.Models.Beta.Messages;
using NonBeta = Anthropic.Models.Messages;  // only if non-beta types are also needed
```